**New customers turned away after an edit to a live Linked billing app**

New sign-ups can stall after a developer edits a live Linked billing app (Claude Platform OAuth, beta), because linking is narrowed until Anthropic approves the edit. Only named testers can connect in that window. The earlier roster reappears in the Claude Console, and the developer is free to change who is on it. Approval reopens linking to every eligible customer and hides the roster. The setting behind this is **Who can link**, which shows **Test users only** while approval is pending.